A farm equipment dealer is adding a new parts-manual repository to every toolset that Claude uses in Slack. The developer's checklist has a single step, "run the script," and the service manager asks whether anything needs doing by hand.

It might. Each toolset is a Claude Tag Bundle, a named set of access with optional instructions. The Claude Tag API, in beta for Claude Enterprise organizations only, can change parts of a Bundle, including instructions, GitHub repositories, plugins, credentials, and allowed and blocked domains. Some Bundles are exceptions that the API can't change, and claude.ai is the only place to edit their contents. The developer should check the dealer's Bundles against the Claude Tag Bundle rules and limits, which identify the unchangeable ones, and add a claude.ai step to the checklist for any that match.